To get a fresh Claude Approvals evaluation of the latest commit without pushing anything, post a new comment on the pull request, which takes write access. Expect charges, because classifiers such as Code Review can run again and those runs are billed. For a pull request from a fork, review the change beforehand, append the full SHA of the latest commit, and include no other text. Otherwise the command only has to stand by itself on the comment's first line. The command is `@claude approvals rerun`.